No bucket appears in your Google Cloud project after you register one with the Admin API for Enterprise Frontier Safeguards (beta) customer-owned storage, and that is expected. The call only tells Anthropic which bucket you intend to use, so that the Claude Console can prepare Terraform commands with your own values. The actual bucket comes into existence later, when you apply the Terraform file. The thing that registration does produce lives on Anthropic's side: the API names it an External Storage, while the Claude Console labels it a storage destination.